**`SELF_SIGNED_CERT_IN_CHAIN` during Claude Code `/login`**

`SELF_SIGNED_CERT_IN_CHAIN`, or the message "Could not verify the gateway's TLS certificate", appears when Claude Code's `/login` connects to a Claude apps gateway whose TLS chain is signed by a private certificate authority (CA) that is missing from the CLI host's trust store. If the CA is already installed in the OS trust store, make sure developers are on a current runtime. Otherwise, set `NODE_EXTRA_CA_CERTS` to the CA certificate PEM before launching Claude Code. The first-connect fingerprint prompt still applies.